**`text` or `thinking`: the block that holds a pre-call remark**

A `text` block is one of two places where the Claude API delivers a remark that Claude makes ahead of a tool call. The other place, used on some models, is a `thinking` block, where the remark takes the form of a progress update. Because the location depends on the model, an application that displays these remarks shouldn't assume that they always come in `text` blocks.